**In a Zoom Meeting SDK app for Windows, I register my event handlers during initialization, before authenticating. Is that the right sequence?**

Yes, that matches the lifecycle order in the Zoom plugin's Meeting SDK Windows preflight runbook. The runbook, which ships with the partner-built Zoom plugin for Claude, gives four steps:

1. Initialize the SDK and register event handlers.
2. Authenticate the SDK session/token.
3. Join or start the meeting or webinar with role-appropriate credentials.
4. Handle in-meeting events and network/media state updates.

Handler registration belongs to the first step, so it is already done when authentication happens, and authentication in turn comes before any join or start.